The webhook-demo agent in anthropics/claude-quickstarts has a system prompt that includes a fallback for sandboxes without a shell. It warns Claude that some hosts provide none, and it names five tools to use if bash reports that it is not available: read, write, edit, glob and grep. The instruction in `agents/webhook-demo.md` is worded this way:

```text
Some hosts provide no shell. If bash reports that it is not
available, do the work with read, write, edit, glob, and grep.
```